**Steps to remove a Slack channel via the Claude Tag API, in order?**

The basic sequence in this beta API, which is limited to Claude Enterprise organizations, has three steps:

1. Find the channel's `slch_` ID and turn Claude off by setting `enabled` (C# and Go: `Enabled`) to `false`. Under a restricted compliance configuration, such as zero data retention, you only find the ID.
2. Check what the channel inherits from its Slack workspace. If Claude must stay off and the workspace has it on, keep the channel. This check isn't enough for a channel shared across an Enterprise Grid.
3. Review the channel in claude.ai, because removal also deletes configuration that the API doesn't show. Export any transcripts you must keep, then send the delete request.

The removal can't be undone.